A programmer in Osaka begins each Claude Code session by typing "please answer in Japanese." He can drop the habit by adding the `language` setting, which makes Claude respond in a language other than English by default:

```json
{
  "language": "japanese"
}
```

The value is a string and is accepted in any settings file: user, project, local or managed. Responses have no fixed list of languages. Claude Code hands the text to Claude verbatim as an instruction to always reply in that language, so `"spanish"`, `"french"` or any other language name Claude can read will work. Spelling deserves a second look, because Claude Code doesn't validate the value. A typo produces no error message and simply reaches Claude exactly as written.